**Building a search result block in Go**

To put a retrieved passage into a Claude API message from Go, a developer needs a value that `anthropic.NewUserMessage` accepts as a content block. One way in the Anthropic Go SDK is a union struct literal: fill in an `anthropic.SearchResultBlockParam`, take its address, and assign that pointer to the `OfSearchResult` field of `anthropic.ContentBlockParamUnion`. What results is a `search_result` block.

```go
result := &anthropic.SearchResultBlockParam{
    Source:  "https://docs.example.com/auth",
    Title:   "Authentication",
    Content: []anthropic.TextBlockParam{{Text: "Send the API key in the Authorization header."}},
}
msg := anthropic.NewUserMessage(anthropic.ContentBlockParamUnion{OfSearchResult: result})
```